Up to $45,000 is the total reached by adding the maximum value of every partner offer, at list prices as of September 2026, in a package of discounts and credits for members of Anthropic's Claude Startups program. A given company may be unable to receive or combine every offer, and each one falls under the terms of the partner providing it. The real value varies with team size, plan and the offers redeemed. The package is called the Claude Startup Stack.